**Q: I tagged our Azure Key Vault key for Claude a while back, so the tag can't be why verification fails, can it?**

It can. For customer-managed encryption keys (CMEK) on Azure Key Vault, the organization tag has to be on the key's current version, so look at that version specifically and confirm the tag is there and correct.

The key's type is the other property to check. It must be a supported type, and an AES key must be at least 256 bits long. If the type is unsupported or the AES key is shorter than that, create a key of a supported type and add that new key instead.